**Starting a new agent on the Claude API. Do I design a custom tool for every action up front, or is there a simpler starting point?**

Start with bash for breadth. A bash tool can perform almost any action, so it covers a lot of ground early. Then promote an action to a dedicated tool, one with its own typed arguments, when your harness (the code handling Claude's tool calls) needs to do one of these:

- **Gate** it, such as holding `send_email` for user confirmation.
- **Render** it, such as showing a question as a modal.
- **Audit** it through an action-specific hook.
- **Parallelize** it, such as marking read-only `glob` and `grep` as parallel-safe.

Promotion matters in these cases because bash gives the harness only an opaque command string, with the same shape for every action.